**Am I right that losing 'logos' and losing dollars are separate measures in the unit-economics skill from Anthropic's private-equity plugin?**

Yes, the skill treats them as two metrics. In the unit-economics skill, which is published in the anthropics/financial-services GitHub repository, logo churn is the percentage of customers lost and dollar churn is the percentage of revenue lost. It notes that dollar churn is often different from logo churn. The same group of retention and expansion metrics includes the expansion rate, defined as upsell plus cross-sell as a percentage of beginning ARR (annual recurring revenue). Gross retention and net retention complete the group.